The Super.com integration for Claude returns more than prices, according to its listing in the Claude marketplace. The listing names four things that results include: hotel ratings, amenities, photos and a direct booking link. It presents these as the means for a user to compare options, with the booking itself then made on Super.com.